`/aiservices/scribe/transcribe` is where a backend upload proxy sends `multipart/form-data` in the model that the partner-built Zoom plugin's Scribe troubleshooting guide (anthropics/knowledge-work-plugins) recommends for Zoom Scribe fast mode, the synchronous transcription mode. The guide asks for one clear model per service boundary. The client uploads multipart to the app's own backend, the upload proxy forwards multipart to that endpoint, and a backend URL-based submit sends a JSON body with a `file` URL. Its preferred fix is two separate request paths, one for uploaded files and one for URL-based files.